**"No news. The wait ended after 0 seconds."**

That sentence suits a message that brings no late result, leaves an async call running, and answers Claude with no delay. Had you held the call for 45 whole seconds, the number would be 45. Two sibling strings cover the other cases on the Claude API: `A result arrived.` when a late result, final or still running, is in the message, and `No call is running.` when there's none and nothing remains in progress. The API doesn't verify these strings. They are Anthropic's recommended `content` for answering a `wait` call.